**Which headers does the Claude API's vault retrieval call accept?**

*I'm writing a thin HTTP wrapper and want to expose the right header options for fetching a Managed Agents vault. What's listed, and what are the types?*

Three headers are listed for the beta Retrieve a Vault endpoint (`GET /v1/vaults/{vault_id}`), and each is marked optional. `anthropic-version` takes a string. `anthropic-beta` takes an array of `AnthropicBeta` values. `anthropic-workspace-id` takes a string.

Although they are optional in the listing, Anthropic's example requests all send `anthropic-version: 2026-10-21` and `anthropic-beta: managed-agents-2026-04-01`. The Claude Platform on AWS example also sends `anthropic-workspace-id`. Authentication comes on top of these three, for instance `Authorization: Bearer $ANTHROPIC_API_KEY` when calling `api.anthropic.com` directly.